Zero cache creation tokens alongside 100000 cache read tokens, on a retry sent to a second model after a refusal, is what a successful credit can look like on the Claude Messages API. The credited tokens have shifted out of `cache_creation_input_tokens` and into `cache_read_input_tokens`, so they are billed as reads. To verify that the fallback credit beta (header `fallback-credit-2026-07-01`) caused this, inspect the retry's response and look for this entry under `usage`:

```json
"fallback_credit": { "status": { "type": "redeemed" } }
```

The field to read is `usage.fallback_credit`.